**Choosing a limit with the right margin**

A translation agency's developer is launching a large subtitle job and must pick a spending limit. The agency has a discount, so the developer's first idea is to enter the exact discounted budget and treat it as an instant stop.

Neither assumption holds on Claude Models on Google Cloud (Anthropic managed), the Claude API run by Anthropic and reached through a Google Cloud project. Spend is counted at list prices, before discounts, so the limit should be worked out in list-price terms. At a limit set in the Claude Console, requests return the spend limit error, which the job should handle.

The cutoff can also lag. Recent usage can take a few hours to count, so requests can keep succeeding for a while after passing a limit or the usage tier's monthly cap. The agency pays for that usage too.